When a feature about to launch touches personal data, when marketing or product puts forward an idea with regulatory implications, or when someone must know the approvals and jurisdictional requirements before going ahead, Anthropic's legal plugin has a command for the job. The user describes the plan in place of the arguments, for instance "We're adding biometric authentication to our mobile app", following the hint "<action or initiative to check>". The command is the `compliance-check` skill, called like this:

```
/compliance-check $ARGUMENTS
```